A managing partner at an accounting firm had started using Claude for drafting and research, but she noticed it knew nothing about which of her colleagues had ties to which clients. She wanted to find out whether an add-on existed that dealt with relationships across the whole firm rather than one person's contacts.

The Claude marketplace on claude.com lists a plugin called Introhive that is aimed at this need. Its tagline reads "Power your AI with firm-wide relationship intelligence." The word "firm-wide" matches what she was after: the listing describes access to the firm's collective relationship network. To get started, she can open the Introhive page in the Claude marketplace at claude.com/marketplace/plugins/introhive and use the "Add to Claude" link shown there, which opens in a new tab.